Show notes for a podcast network are drafted by Claude Sonnet 4.6, and each request caps the model's reasoning at a fixed number of tokens. The calls work today. Ahead of a move to Claude Sonnet 5, the developer wonders whether that cap can come along.

It cannot. The cap is the `budget_tokens` parameter of extended thinking on the Claude API, and its status depends on the model:

- **Removed, with a 400 error if sent:** Claude Fable and Mythos 5/5.1/5.2, Claude Opus 4.7 and later, Claude Sonnet 5 and later.
- **Deprecated:** Claude Opus 4.6 and Claude Sonnet 4.6.

Adaptive thinking is the replacement on all of these models, so the developer can change the Messages API body now, while still on Claude Sonnet 4.6, by dropping `budget_tokens` and sending:

```json
"thinking": {"type": "adaptive"}
```